HIPAA readiness for a Claude API organization is permanent once enabled. An administrator can't disable the configuration afterward. It also may not take effect at once: after you accept the Business Associate Agreement (BAA) in the Claude Console, the HIPAA readiness controls can take up to an hour to apply. The Console setup therefore ends with a waiting step that follows acceptance of the agreement.